Whichever PowerPoint template is being filled, six conditions always apply to the finished pitch deck. Colored instruction boxes are gone, leaving body content in dark text on a light background as the template dictates. Nothing crosses the slide edges, formatting is consistent, and pasted charts or tables fill the area meant for them. Tables are real table objects rather than tab-separated text, and all text contrasts enough with its background to be read. These are the non-negotiable MUST requirements of the pitch-deck skill in Anthropic's financial-services GitHub repository.